`Up` and `Down` control focus in a Claude Code tabbed dialog. Such a dialog has two areas, the tab row and the content of the current tab, and these two keys move focus between them. Focus determines what reacts to the keyboard: a list in the tab's content responds to keys only while it has focus.